Inscribe chose Claude to power its AI Risk Agents after evaluating AI technologies, and Anthropic's case study gives speed, accuracy, and privacy measures as the reasons. CTO Conor Burke explained: "Claude stood out for its performance, low latency, and ability to scale costs according to task complexity. Crucially, Claude's approach to data privacy aligned with our need to protect sensitive financial information." The case study does not name a specific Claude model.